The **Products** step in the Claude for Government organization setup wizard, where an organization owner turns on the Claude applications members sign in to, also shows products that are not available. Such a product still appears on the step, but its switch is disabled and a note says to contact Anthropic.